**Q: What kind of key do I need to change which plugin version our members get?**

Use an Admin API key that has the `write:plugins` scope. That is the credential accepted by the Update Plugin endpoint, `POST /v1/organizations/plugins/{plugin_id}`, which sets the version of an organization-owned Plugin that is served to members. In a curl request the key goes in the authorization header:

```bash
-H "Authorization: Bearer $ANTHROPIC_API_KEY"
```

The endpoint is part of the Plugins API, available to Claude Enterprise organizations only. Claude Platform (Claude Console) organizations and organizations with HIPAA readiness enabled cannot use it.